A site reliability engineer at a company that processes card payments forks Anthropic's On-Call Kit and opens the folder of triage playbooks. He finds files about broken tests and a stalled merge queue, neither of which has ever paged his team. Should he leave them alone, or write over them?

He should replace them. In the On-Call Kit, `skills/triage/references/` holds one file per failure class, a category of thing that goes wrong, and the README says these classes "are yours to replace." Its own example fits his case: a payments on-call would swap the CI files for payments ones.

```
test-failures.md  →  card-declines.md
merge-queue.md    →  webhook-lag.md
```

The pairing above is only for display; what the README states is that `card-declines.md` and `webhook-lag.md` stand in `skills/triage/references/` instead of `test-failures.md` and `merge-queue.md`.